**Q: Is there anything in Anthropic's GitHub repos about handling a Zoom Contact Center app when the agent jumps between conversations? I keep losing half-finished work.**

Yes. Anthropic's knowledge-work-plugins repository on GitHub has a partner-built folder, and the Zoom plugin inside it includes a use-case guide titled "Contact Center App Lifecycle and Context Switching." Its stated goal is to "Build a Contact Center app that survives engagement switching without losing in-progress work." The Zoom plugin is a Claude plugin for planning, building, and debugging Zoom integrations. The guide's path in the repository is `partner-built/zoom-plugin/skills/general/use-cases/contact-center-app-lifecycle-and-context-switching.md`. It covers the problem, the skills needed, a six-step recommended pattern, failure modes to avoid, and pointers to implementation references.